**Interrupting a session that's already halted on budget is a harmless no-op, isn't it?**

Only if the session has no open workflow runs. When all threads of a Claude Managed Agents session (beta) are paused at the budget cap, `user.interrupt` is accepted, stops no thread because none is running, and doesn't appear in the event list.

Open workflow runs are a different matter. The interrupt can pause them, just as an interrupt at any other time can, and a run paused that way does not resume when you change or remove the budget. To continue it, first change or remove the budget, then send a `user.message` asking the agent to continue its runs.